**Sending an MCP server's prompt to Claude**

A prompt stored on a Model Context Protocol (MCP) server can serve as the conversation sent to Claude. Fetch it by name with `get_prompt` on the MCP session (`mcp_client` here), then convert its messages for `client.beta.messages.create(...)` on an async Anthropic client. The Anthropic Python SDK function that does the conversion is `mcp_message`, available on Python 3.10+ after `pip install anthropic[mcp]`.

```python
from anthropic.lib.tools.mcp import mcp_message

prompt = await mcp_client.get_prompt(name="my-prompt")
messages = [mcp_message(m) for m in prompt.messages]

response = await client.beta.messages.create(
    model="claude-sonnet-5-6",
    max_tokens=1024,
    messages=messages,
)
```